Claude Opus 4.6 (`claude-opus-4-6`) supports extended thinking with `budget_tokens` on the Claude API, but it ignores the `interleaved-thinking-2025-05-14` beta. That beta is the usual way to make extended thinking continue after tool results rather than run once at the start of the turn. On Claude Opus 4.6, use adaptive thinking to get thinking after tool results.